**The AI behind an internal app builder and its agents**

Working with a company's data, its documents and its existing systems is the job that one Claude Marketplace listing assigns to Claude. In that product, a platform for internal apps, workflows and AI agents, both the builder and the agents run on Claude. The listing states it this way: "Claude powers Major's builder and agents, working with your company's data, documents, and the systems you already use." The platform is Major.